# Which Zoom Windows Listener Method Handles Which Event?

These questions cover the secondary methods in the C++ listener templates that the partner-built Zoom plugin for Claude (in Anthropic's knowledge-work-plugins repository) provides for the Zoom Meeting SDK on Windows.

**Where does an app learn that it must authenticate again?**
`onZoomAuthIdentityExpired()` in `AuthServiceEventListener` carries that signal. The same class implements `onZoomIdentityExpired()`, `onLogout()` and `onLoginReturnWithReason(LOGINSTATUS ret, IAccountInfo* info, LoginFailReason reason)` alongside its main handler, `onAuthenticationReturn`.

**Which method reports AI Companion turning on or off?**
That job belongs to `MeetingServiceEventListener`:

```cpp
void MeetingServiceEventListener::onAICompanionActiveChangeNotice(bool isActive) {
    std::cout << "AI Companion " << (isActive ? "activated" : "deactivated") << std::endl;
}
```

**What else does the meeting listener cover apart from status changes?**
It implements `onMeetingStatisticsWarningNotification(StatisticsWarningType type)`, `onSuspendParticipantsActivities()` and `onMeetingParameterNotification(const MeetingParameter* param)`. The last of these checks its pointer for null before logging.

**How is a change in recording permission reported?**
In `MeetingRecordingCtrlEventListener`, `onRecordPrivilegeChanged(bool bCanRec)` logs the privilege as granted or revoked, and `onLocalRecordingPrivilegeResponse(bool bAccept)` logs a local recording privilege as accepted or denied. Request status arrives through `onRecordingPrivilegeRequestStatus(RequestRecPrivilegeStatus status)` and `onLocalRecordingPrivilegeRequestStatus(RequestLocalRecordingStatus status)`.

**Do cloud recording and customized local recording have their own methods?**
Both do, in the recording listener. Cloud recording status goes to `onCloudRecordingStatus(RecordingStatus status)`, and notifications about customized local recording sources go to `onCustomizedLocalRecordingSourceNotification(ICustomizedLocalRecordingLayoutHelper* layout_helper)`.